When a company in Georgia receives a petroleum special invoice, it can look at the invoice and then either confirm or reject it from Claude. Confirming and rejecting apply to received invoices, while viewing covers petroleum special invoices generally. These actions come from the Waybill.ge plugin, which is listed in the Claude marketplace and takes requests in plain language.